**Computer use shows as ZDR eligible. I take that to mean my screenshots never reach Anthropic at all?**

That reading goes too far. Anthropic processes the screenshot images and action requests in real time as part of each API call, and retention for those requests is governed by the API and data retention policy.

Eligibility for ZDR (zero data retention) comes from the tool's design. Claude's computer use tool is client-side: the screenshots, mouse actions, keyboard inputs and any files in a session are captured and stored in your own environment, not by Anthropic. Since your application controls where and how that data is stored, computer use is ZDR eligible. Restrictions apply to Covered Models.